**I raise `ToolError` inside `_browser_state` when my browser disconnects, expecting Claude to read it and recover. Won't that work like it does in other members?**

It won't. Any exception from `_browser_state` (`browserState` in TypeScript), even a `ToolError`, makes the SDK raise `ToolsetUsageError`. Claude reads nothing and the run stops.

In the beta browser toolset of the Anthropic Python and TypeScript SDKs, three other situations also raise `ToolsetUsageError`: a configuration error, a misuse of the SDK during a call, and a call made after `close`. Neither the tool runner nor `tool_result` (`toolResult` in TypeScript) catches it, so the exception reaches the code that called them.